The same approval gates cover every optional connector feeding a cash forecast, including one that the owner added for a tool the skill never listed. After such a connection has been set up by way of `build-connector`, which looks in the connector directory and otherwise uses Zapier, the newcomer is treated as one more optional connector. This rule is stated in cash-flow-snapshot, a skill in Anthropic's Small Business plugin on GitHub at anthropics/knowledge-work-plugins.